**I'm new to the Plugins API. Can someone show me a curl command that checks a zipped marketplace before we connect it to claude.ai?**

Use Validate Plugin Marketplace Archive, which tests the `.zip` without connecting or storing it:

```bash
curl https://api.anthropic.com/v1/organizations/plugin_marketplaces/validate_archive \
    -H 'Content-Type: multipart/form-data' \
    -H 'anthropic-version: 2026-10-21' \
    -H "Authorization: Bearer $ANTHROPIC_API_KEY" \
    -F 'archive=@/path/to/archive'
```

`$ANTHROPIC_API_KEY` must be an Admin API key carrying the `read:plugins` or `write:plugins` scope; `read:org_audit` and `read:compliance_org_data` don't grant access. Your organization has to be on Claude Enterprise, since Claude Platform (Claude Console) organizations and those with HIPAA readiness enabled can't use the Plugins API. Both validation endpoints share a limit of 10 requests per minute per organization.